**Claude paused my usage at work. How do I get more, and why would it happen when I'm still under my own limit?**

Claude Enterprise notifies you in the product as you approach your spend limit. Once you hit it, click "Request more usage" to send an increase request to your admins without leaving Claude. Your admins should be able to tell you who approves these requests and how long it usually takes.

A pause while you're under your personal limit can come from a pooled budget. If your group shares one pool, usage can pause when that shared pool runs out, even though you haven't reached your own limit.